Refreshing a token that happens to be interpolated into a tool's description changes that description's text on the next Claude API request. For models with preserved thinking, such as Claude Fable 5.2, changed text means the tools no longer match what earlier `thinking` blocks were signed against, and reasoning is dropped (`drop_block`) or the request fails (`error`). Dates, live listings and version strings behave the same way. The rule that prevents this is to freeze every `tools` entry, both its description and its schema, for as long as the conversation lasts.